**How do I get readable reasoning back from Claude Haiku 5.5?**

*While tuning prompts on Haiku 4.5, I liked skimming the thinking summaries. Now my logs hold a `signature` and nothing else.*

You have to ask for the summary. By default, Claude Haiku 5.5 returns thinking blocks whose `thinking` field is empty, each with only a `signature`. Add a `display` value to the thinking setting in your Messages API request:

```json
{
  "model": "claude-haiku-5-5",
  "max_tokens": 16000,
  "thinking": { "type": "adaptive", "display": "summarized" },
  "messages": [{ "role": "user", "content": "..." }]
}
```

With `"display": "summarized"`, Claude Haiku 5.5 sends summarized thinking, as you had on Claude Haiku 4.5. Requests that omit it keep getting empty thinking text.